**A URL in chat instead of a second copy**

When a Claude for Manufacturing run publishes a dashboard, what the user receives in chat is its URL rather than the dashboard's content pasted in again. Pasting it would put the same page in front of the user two times. The behavior follows from the "Do not deliver the page twice" item in the plugin's house artifact style, `shared/artifact-style.md`, which addresses published dashboards specifically.